After an organization relaxes its plugin policy, some machines may still lack the official Claude Code marketplace. The cause is memory: a machine that ever ran under a policy blocking that marketplace, for instance an `[]` allowlist lockdown, has the blocked attempt on record, and Claude Code makes no new attempt by itself. A user can restore it by running `/plugin marketplace add` manually. An administrator can restore it through settings, by naming one of its plugins in `enabledPlugins` or by declaring the marketplace in `extraKnownMarketplaces`.